"We have no signed credential, so we're stuck with the long URL," reads a comment in the source code of a desktop subtitle-timing editor. The app is registered as a public client for Claude account login, and the author assumed that sending parameters ahead of time is reserved for apps that prove their identity.

The comment is wrong for signing in with Claude (beta). A public client can choose either style of authorization request:

- A standard request carries the parameters in the query string.
- A pushed authorization request carries them in the body of a request to `https://auth.claude.com/v1/oauth/par`, and the returned `request_uri` goes into the authorization URL.

As a public client, the editor sends no client assertion. Of the client authentication parameters, it sends `client_id` and nothing else. Endpoints and behavior can change during the beta.